# Lab notebook: getting schema-shaped JSON from Claude with an OpenAI client

**Aim.** Extract order fields from emails as JSON, using an official OpenAI SDK pointed at `https://api.anthropic.com/v1/`, Anthropic's compatibility layer for testing Claude.

**Attempt 1: `response_format` set to `json_object`.** Result: 400 error. The layer accepts a single form of `response_format`, namely `json_schema` with `strict: true`. Every other value, `text` included, is refused.

**Attempt 2: a tool with `strict` on.** The request was accepted, but `strict` under `tools[n].function` is ignored, so the tool arguments are not guaranteed to match the schema. The tool's `name`, `description` and `parameters` are fully supported. The same holds for `functions[n]`, the field that OpenAI deprecated in favor of `tools`. Strict validation of tool input calls for structured outputs on the native Claude API.

**Attempt 3, dropped at planning: forcing the tool.** Setting `tool_choice` to `"required"` or to a named function returns a 400 error on some Claude models, which need `"auto"`. A forced call is therefore not portable across a model lineup.

**Attempt 4: `json_schema` with `strict: true`.** This is the supported route. Notes for the schema author:

- The JSON Schema limitations of Claude's structured outputs apply.
- Text in `response_format.json_schema.description` is ignored. Guidance such as "One order per email" belongs in a `description` inside `schema`.
- When `finish_reason` is `"length"`, the JSON can be truncated or missing. Discard it and resend with a larger `max_tokens` or `max_completion_tokens`. If it ends that way again, stop resending and check that prompt and schema ask for the same keys and values. On models later than Claude 5.5, that value can also mean the response doesn't match the schema.